**What role does a spend dashboard need?**

*I'm building a read-only usage and cost dashboard for Claude Models on Google Cloud (Anthropic managed). Is Claude Viewer enough?*

Viewer falls short, and so does User. The usage and cost report permissions are included in just one predefined role, `roles/claude.admin`. Two permissions cover three routes:

- `usageAnalytics.list` authorizes `GET /v1/organizations/usage_report/messages` and `GET /v1/organizations/analytics/usage`.
- `costAnalytics.list` authorizes `GET /v1/organizations/analytics/cost`.

A dashboard that shows both usage and cost needs both permissions. The `list` suffix marks them as read-only, but `roles/claude.viewer` bundles the `get` and `list` permissions for workspace resources and omits these two. A caller without the matching permission gets an HTTP 403 error from Google Cloud.